Lena works in a very large monorepo, and a push to it was rejected even though her GitHub CLI login seemed fine. She could not see what her token was missing.

A likely suspect is the token's scopes, the permissions GitHub attaches to it. Pushes to very large repositories can be rejected when the GitHub CLI token lacks the `workflow` scope. Claude Code 2.1.248 (August 27, 2026) added a warning for exactly this case to the `/web-setup` command: it appears when the GitHub CLI token does not have `workflow`.

On that version or later, Lena runs `/web-setup` in Claude Code and checks for the warning. If it shows, the token needs the `workflow` scope. The risk is described as possible, not certain, and it concerns very large repositories like hers.